**Where can I learn to test my Claude prompts systematically? Is there a knowledge check?**

Go to the "Prompt evaluation" module in Claude Academy's course "Building with the Claude API". After an introductory lesson on prompt evaluation, it teaches a typical eval (evaluation) workflow, generating test datasets and running the eval. Two lessons on grading follow: model-based grading first, then code-based grading. The knowledge check comes right after code-based grading. It is the "Quiz on prompt evaluation", listed at 5 minutes, and it is quiz 2 of the 8 in the course. The next lesson after the quiz is Prompt engineering.